Rukmini maintains an open-source charting library and wants an assistant that answers questions and makes code changes in her GitHub issues and pull requests. She plans to connect it straight to Anthropic's API and wire it up by hand.

Claude Code Action (`anthropics/claude-code-action`) is a GitHub Action that does this work, and its manual setup for the direct API has three steps. Rukmini must be a repository admin to complete them.

1. She installs the Claude GitHub app on the repository from https://github.com/apps/claude.
2. She adds authentication to the repository secrets, either `ANTHROPIC_API_KEY` or `CLAUDE_CODE_OAUTH_TOKEN`.
3. She copies the workflow file `examples/claude.yml` from the action's repository into her own `.github/workflows/` directory.

A contributor without admin rights on the repository cannot finish this setup and would need an admin such as Rukmini to do it.